Makebox Ghl is the connector included in Appointment Booking for GoHighLevel, a MakeBox plugin in the Claude marketplace. The plugin's listing names it first under "What's included" and gives its destination: it connects to `mcp.makebox.ai`. Eight skills for GoHighLevel work, among them `book-appointment` and `show-schedule`, are listed after it as the rest of the plugin's contents.